# Deployments in Claude Managed Agents and how they are updated

In Claude Managed Agents, a deployment is a configured instance of an agent. It ties that agent to everything it needs in order to run autonomously: an environment, credentials, initial events and, optionally, a schedule.

An existing deployment is changed through the Claude API's beta Update Deployment endpoint:

```
POST /v1/deployments/{deployment_id}
```

The `deployment_id` path parameter is the unique identifier of the deployment being edited, for example `depl_011CZkZcDH3vPqd7xnEfwTai`. Anthropic's example request carries the beta header `anthropic-beta: managed-agents-2026-04-01`. A successful call returns the updated deployment as a `BetaManagedAgentsDeployment` object.

## Partial updates

The request body has eleven possible parameters: `agent`, `async_tools`, `budget`, `description`, `environment_id`, `initial_events`, `metadata`, `name`, `resources`, `schedule` and `vault_ids`. None of them is required. Any field left out of the body keeps the value it already has, so a request needs to contain only what is changing.

## Omitting is different from clearing

Leaving a field out preserves it, whereas clearing a field removes its value, and only some fields allow that.

| Field | Can it be cleared? |
|---|---|
| `agent` | No |
| `environment_id` | No |
| `initial_events` | No |
| `name` | No |
| `async_tools` | No, it cannot be null |
| `budget` | Yes |
| `description` | Yes |
| `resources` | Yes |
| `schedule` | Yes |
| `vault_ids` | Yes |

The four fields marked plainly "No" can still be given new values. The restriction is that a deployment cannot be left without an agent, an environment, initial events or a name.